**Reading a check title such as "Waiting on human review from any person (1/2)"**

A GitHub pull request check with the title **Waiting on human review from any person (1/2)** is stating what the pull request still needs. If **(observe mode)** leads the title, the check is displaying the decision that the repository's approval policy would make, because enforcement was off at the time of the run. Titles like these belong to the check called **Claude Approvals**, which the public beta feature of the same name (Team and Enterprise plans) puts on pull requests that it evaluates.